**Last week I scheduled a seat change for renewal on our Claude Team plan. Can I queue a second one on top of it? We also have a new hire about to accept an invite.**

Changes don't stack. A Team plan can have just one scheduled seat change pending at any time, and three things replace whatever is pending: submitting a new scheduled change, adding seats, or accepting a new invite. So a second submission would take the place of last week's rather than being added to it, and your new hire's accepted invite would replace the pending change as well. Keep that in mind when deciding the order in which you do these things.